**Changing an existing Claude Tag credential through the API**

To alter a secret that a Claude Tag Bundle already holds, while keeping that secret's identifier, send the new field values as JSON in a `POST` request. The path names two things: which Bundle owns the credential (an ID starting with `capp_`) and which credential to change (an ID starting with `apc_`). On `https://api.anthropic.com`, the path has this shape:

```
/v1/organizations/claude_tag/bundles/{bundle_id}/credentials/{credential_id}
```

This beta Claude API operation is named Update Bundle Credential. A credential whose `read_only` is true is changed in claude.ai.